**If we run a pilot on Claude Platform on AWS this month and our private offer is accepted next month, does the discount get backdated to cover the pilot?**

There is no backdating. On Claude Platform on AWS, a private-offer discount takes effect when the offer is accepted. It cannot be applied retroactively, so the usage from a pilot that runs before acceptance won't receive it.

Customers who already hold an Amazon Bedrock private offer should act before signing up: contact your Anthropic or AWS account representative first. Doing it in that order lets the discount apply from your very first request on Claude Platform on AWS, so that no early traffic falls before the acceptance date.